**`stream.isSupportHDVideo()` in the Zoom Video SDK for Web**

`stream.isSupportHDVideo()` reports whether 720p video is supported in the Zoom Video SDK for Web. It is called on the media stream returned by `client.getMediaStream()`. The Zoom plugin's video-sdk/web skill, in Anthropic's knowledge-work-plugins repository, advises checking HD capability before enabling it, so its example runs `startVideo({ hd: true })` only when the check passes.

```javascript
const stream = client.getMediaStream();
const hdSupported = stream.isSupportHDVideo();

if (hdSupported) {
  await stream.startVideo({ hd: true });
}
```